**Troubleshooting: Claude API output spend shifted after a model change**

*Symptom.* An application calling the Claude API switched to a different model. Its prompts stayed the same, its requests set neither `thinking` nor `effort`, and output-token spend moved anyway.

*First suspect: the effort default.* `effort` is a setting that trades cost against intelligence, and its default level differs from one Claude model to another. A request that leaves it unset can therefore run one level higher or lower once the model changes.

*Second suspect: default thinking.* When both parameters are omitted and the model's default runs thinking, that thinking is an output-token line item hidden from anyone who reads only the visible reply. Find out what the new model does with both parameters absent.

*How to confirm.* Look the answer up instead of recalling it. Per-model defaults, whether a model accepts `effort`, which levels it supports, and whether a feature is available on Amazon Bedrock, Vertex AI or Microsoft Foundry all change across releases. Anthropic's current documentation and the live Models API hold the present answer. Where the response carries it, `usage.output_tokens_details.thinking_tokens` meters thinking spend directly.

*Also rule out the visible side.* Record how long the visible responses run and what value `max_tokens` has in the request code. These two facts help separate longer answers from unseen thinking.

*Follow-up.* Ask whether the model and effort level were ever swept against an eval, meaning that several settings were run on the project's test cases and scored. Note as well whether the model is a generation or two behind the current one in its tier, since moving up is itself a cost lever.